**Briefing: the foreword of Anthropic's retail AI guide**

**Document.** "The enterprise AI transformation guide for retail," published by Anthropic. Its first chapter is a foreword titled "The AI imperative for retail: what separates leaders from laggards."

**The problem it describes.** Retail leaders, in the foreword's account, are under intense pressure. They work with razor-thin margins, they compete in a market where Amazon and digital-native brands have elevated customer experience expectations, and they serve customers who want instant gratification and personalized service.

**The outside evidence it cites.** Two figures come from PwC rather than from Anthropic. PwC reported that 88% of executives planned to increase AI investment in their teams during the year in which the guide was written. The guide pairs that number with a second one: 53% of industries were increasing AI usage year-over-year.

**Where its method comes from.** Anthropic says it developed a structured approach to retail AI transformation by working alongside retail leaders, and it names three of them as examples: Shopify, L'Oréal and Lotte Homeshopping.

**What a reader should be able to do with use cases.** One stated aim is to teach retail leaders to identify high-impact use cases specific to retail. A use case here is a particular job to which AI is applied. The range the foreword gives runs from customer service automation and content generation to demand forecasting and inventory optimization.